**Decision guide: can `onFailure: "block"` protect this hook event?**

In the Claude Agent SDK, a hook matcher can carry `onFailure: "block"` (TypeScript v0.3.317 or later) or `on_failure="block"` (Python v0.2.177 or later), so that a failed callback blocks the action. Its effect depends on the event, so find your event below before relying on it.

**Is the event `Stop`, `SubagentStop`, `TaskCompleted` or `TeammateIdle`?** The option has no effect there. These four events ignore it, and the action proceeds after a failed callback.

**Is it `PermissionRequest`?** The protection depends on order. Your application's `canUseTool` callback may answer first, and a block that arrives after that answer doesn't count.

**Is it `PostToolUse`?** That event fires after a tool call succeeds, so nothing is left to prevent. Claude is given the failure as feedback and reads the tool's original output anyway. A timeout is quieter still: Claude gets the original output and no feedback about the failure. A check that must stop a call before it runs belongs on `PreToolUse`.

**Is it `PreCompact` or `Elicitation`, and is the callback slow?** Any callback that runs past its timeout is handled by the hook timeout rules. With `"block"` set, a timeout blocks these two events as well. The limit comes from the matcher's `timeout` field, in seconds, or from the event's default when the field is omitted.

**Is it `WorktreeCreate`?** Check the return value first. This callback must supply `hookSpecificOutput.worktreePath`, whereas `{}` is the usual reply from a callback with no opinion.